**Bounding one agent session, beyond lowering the average**

Anthropic's coding benchmark of October 21 to 23, 2026, run on Claude Managed Agents, reported an average of $4.78 USD per attempt for Claude Opus 5.5 alone at `medium` effort. An average describes typical spend and sets no upper bound on any one session. To fix the most that a session can cost, Managed Agents offers a hard dollar cap called a session budget, covered at platform.claude.com/docs/en/managed-agents/budgets.